An IT lead at a school hears that the custom Zoom classroom layout stutters on the teachers' older laptops, and he asks the contractor what can be tuned.

The Layers API reference in the Zoom plugin's zoom-apps-sdk skill (anthropics/knowledge-work-plugins) lists performance tips for apps built on the Zoom Apps SDK Layers API. Animations should use `requestAnimationFrame`. Draw calls should be minimized, with updates batched when possible. A complex background should be pre-rendered to a single canvas `ImageData`. The `zIndex` values that set stacking order should stay low, in the 0–10 range, and unused elements should be cleared to free resources, which is what `clearParticipant`, `clearImage` and `clearWebView` are for.

The reference also advises testing on lower-end hardware, such as those laptops. For full-screen images it says to tile the screen because of the HiDPI limitation: `drawImage()` does not directly support HiDPI image sizes.